**How the Python MCP weather tools call the National Weather Service**

Both tools in the Python Model Context Protocol (MCP) weather tutorial receive either parsed JSON or `None` from each weather request, with `None` standing for any exception along the way. Each request is an async GET made with `httpx2`, the HTTP client that the Python MCP SDK (2.4.0 or higher) itself depends on, so installing `mcp` brings it in. It carries a `User-Agent` header, asks for `application/geo+json` and sets `timeout=30.0`. The helper that holds this logic is `make_nws_request(url)`.

```python
headers = {"User-Agent": USER_AGENT, "Accept": "application/geo+json"}
async with httpx2.AsyncClient() as client:
    try:
        response = await client.get(url, headers=headers, timeout=30.0)
        response.raise_for_status()
        return response.json()
    except Exception:
        return None
```